**Which tools does Claude actually get once I add the ICE Data Services plugin? I'd like the exact names.**

The Claude marketplace listing for ICE Data Services, a plugin for analyzing U.S. fixed income trade and reference data, shows six tools, each beginning with the prefix `ids_`:

```
ids_query_trades
ids_get_reference_data
ids_describe_concept
ids_get_schema
ids_classify_trade_size
ids_compute
```

The names of the first two match the plugin's two described functions. One function is querying bond trades reported to FINRA TRACE and MSRB RTRS, and the other is looking up reference data such as coupon details and maturity dates. The remaining four are `ids_describe_concept`, `ids_get_schema`, `ids_classify_trade_size` and `ids_compute`.